**Companies, Jobs and People: Comparing the Tool Families in Sumble for Claude**

The Sumble plugin for Claude, a company research tool, names many of its tools in parallel patterns. Comparing the families side by side makes the names easier to keep straight.

**Organization lists and contact lists.** According to Sumble's Claude marketplace listing, users can build and manage account and contact lists without leaving the Claude conversation. Each kind of list has four tools with matching verbs.

| Verb | Organization lists | Contact lists |
|---|---|---|
| List | `ListOrganizationLists` | `ListContactLists` |
| Get | `GetOrganizationList` | `GetContactList` |
| Create | `CreateOrganizationList` | `CreateContactList` |
| Add | `AddOrganizationsToList` | `AddContactsToList` |

**Jobs and people.** These two families have three tools each. The listing says Sumble tracks hiring signals from job postings, finds decision-makers by job function and seniority, and enriches contacts with email addresses.

| Jobs | People |
|---|---|
| `FindJobs` | `FindPeople` |
| `GetJobDescription` | `EnrichPerson` |
| `FindRelatedPeopleToJob` | `FindRelatedPeopleToPerson` |

Both columns start with a find tool and end with a related-people tool. The middle row is where the verbs differ: the job family uses get, and the people family uses enrich.

**Tools outside these patterns.** The four families above account for 14 of the plugin's 23 listed tools. Five tools that belong to no such family are `GetAccountInformation`, `GetMyCompanyProfile`, `LogOut`, `Query` and `ListTables`.